The canvas-design skill in Anthropic's anthropics/skills repository tells Claude to anchor an artwork with simple phrases or details positioned subtly, and to use a limited color palette that feels intentional and cohesive. It also asks Claude to embrace a paradox, that of using analytical visual language to express ideas about human experience. The result should feel like an artifact proving that something ephemeral can be studied, mapped and understood through careful attention.